**Fixing a bug and submitting it for review takes more than repo access**

A job worded as "fix the failing test and open a PR" has a step that files on disk cannot cover. In Claude Managed Agents, mounting a repo as a `github_repository` resource gives filesystem access only, which is enough for making the edits, and the `bash` tool then pushes the branch. Opening the pull request itself requires the GitHub MCP server, whose `create_pull_request` tool performs that last action.